**Q: My CLAUDE.md files are getting messy. Is there anything in the Claude marketplace that helps clean them up?**

Claude Md Composer is a plugin listed in the Claude marketplace for that job. According to its listing, it does three things with CLAUDE.md files, which it also calls memory files: it audits them, composes them, and refactors them. The listing names the approach it follows as the "recipe book, not filing cabinet" pattern. The stated aim of that pattern is to keep memory files scannable, token-lean, and organized. For a set of files that has become messy, the audit and refactor functions are the relevant ones, while composing covers writing a CLAUDE.md.